**Turning one tagged block from Claude into a Python dictionary**

Suppose a prompt asked Claude to put one dictionary of athletes and their sports inside `<athlete_sports>` tags, and the reply text is stored in `message`. Getting a Python dictionary takes two steps: pick the first string found between those tags, then parse it as JSON. The Claude Cookbook's JSON mode recipe from March 3, 2024 does both in one line, combining `json.loads` with its helper `extract_between_tags`:

```python
import json
import re

def extract_between_tags(tag: str, string: str, strip: bool = False) -> list[str]:
    ext_list = re.findall(f"<{tag}>(.+?)</{tag}>", string, re.DOTALL)
    if strip:
        ext_list = [e.strip() for e in ext_list]
    return ext_list

athlete_sports_dict = json.loads(extract_between_tags("athlete_sports", message)[0])
```